**Q: I'm new to all this. I have a Claude API key, but when I look at the line that creates `AnthropicMultiModal` in LlamaIndex I don't see anywhere to paste it. Where does it go?**

It goes in an environment variable called `ANTHROPIC_API_KEY`. The Claude Cookbook's "Multi-modal" notebook for LlamaIndex (March 8, 2024) sets that variable from Python in an early setup cell, before the multi-modal LLM object is created:

```python
import os
os.environ["ANTHROPIC_API_KEY"] = "YOUR Claude API KEY"

from llama_index.multi_modal_llms.anthropic import AnthropicMultiModal
anthropic_mm_llm = AnthropicMultiModal(max_tokens=300)
```

Replace the placeholder string with your real key. In that notebook the constructor receives only `max_tokens=300`, which explains why you found no key on that line. Follow the same order: set the variable first, then create `AnthropicMultiModal`.